**Do Claude Opus 5 and Claude Haiku 5.5 handle thinking the same way? I route between them.**

Yes, their rules for the Messages API `thinking` field match, so one code path can serve both.

- Field omitted, or `"adaptive"`: adaptive thinking, with Claude deciding whether and how much to think.
- `"disabled"`: thinking is off, provided effort is `low`, `medium` or `high`. At `xhigh` or `max` the request gets a 400 error.
- `"enabled"` (extended thinking with a token budget): a 400 error.

The trap for a router is the effort condition. If one layer sets `thinking: {"type": "disabled"}` and another sets `output_config.effort`, make sure the second never picks `xhigh` or `max` for those requests on either model.